When the text of a message arriving at a Model Context Protocol (MCP) server is not valid JSON, the server is unable to parse it and reports the failure with code -32700:

```json
{"code": -32700, "message": "Parse error: Invalid JSON"}
```

A client developer who sees -32700 should check whether the JSON text that was sent is well formed. Version 2026-07-28 of the MCP specification calls this JSON-RPC error `ParseError`.